A parser that expects an IP address and a user agent on every Compliance API activity will find them missing on some records: `actor.ip_address` and `actor.user_agent` are absent for certain actor types, such as `anthropic_actor` and `scim_directory_sync_actor`. The user fields depend on the kind of actor too, since `actor.user_id` and `actor.email_address` are present on activities of type `user_actor`. Branch on the field that names the kind of actor, `actor.type`, and read those values only afterward.